**Choosing the SDK helper for each MCP App theming job**

Theming an MCP App for Claude involves three DOM jobs, each with a helper in `@modelcontextprotocol/ext-apps`. To make `light-dark()` values and `[data-theme="dark"]` selectors resolve, the root `color-scheme` and `<html data-theme>` need setting, which `applyDocumentTheme(theme)` does. Putting each entry of the host context's `styles.variables` on `:root` as a CSS custom property is handled by `applyHostStyleVariables(variables)`. Adding the host's `@font-face` rules, a single time, is the work of `applyHostFonts(fontCss)`.